**Might the plugin come back after the review?**

Answer that before cutting off access to a flagged plugin in Claude Enterprise. If the review could clear it, a removal that can be undone fits better than one that cannot. Ownership limits the choice, so check whether the plugin belongs to the organization or sits in a member's personal marketplace. The Plugins API offers a permanent option and a reversible option, and the reversible one is meant for plugins that the organization owns.